Graham coordinates a three-person landscaping crew and has Claude Code answering texts on the office Mac. A new foreman starts on Monday, and Graham needs to add him to the people who can message the assistant, with access going by an approved list.

In the iMessage plugin for Claude Code, the `/imessage:access` command manages pairing, allowlists and policy, which together determine who can message the assistant. Graham uses two forms of it:

```
/imessage:access allow +15551234567
/imessage:access policy allowlist
```

The first, `/imessage:access allow` followed by a contact, allowlists that contact. The number +15551234567 is an example, so Graham substitutes the foreman's real one; contacts can be allowlisted by phone number or Apple ID. The second command sets the access mode to allowlist. Graham has to run these from the terminal, because the plugin accepts access control changes only through direct terminal invocation, never from incoming messages.